Amir leads a medical education team and likes to keep each course's conversations grouped in one place. His organization is on Claude Enterprise with HIPAA compliance activated and Anthropic's Business Associate Agreement (BAA) accepted by the Primary Owner. He has noticed similar groupings in more than one Claude product and treats them as interchangeable.

The feature is Projects, and for BAA purposes the location matters. In Claude Enterprise, Projects are eligible under the BAA only for projects in chat. Projects in other products are not covered, even if they are accessible in the organization. Being able to open such a project therefore tells Amir nothing about coverage. For course work that he wants inside the agreement, he creates and uses the project in chat, which is itself an eligible core feature.